Editors at a restaurant-menu translation service want to read the planning notes that a stronger model gives the translating model, `claude-haiku-5-5`.

The Claude API advisor tool (beta `advisor-tool-2026-03-01`) lets the executor, meaning the request's `model`, consult an advisor named in the tool definition. Readable notes arrive as an `advisor_result` with a `text` field, and only from an advisor that returns plaintext, such as Claude Opus 4.8:

```json
{
  "type": "advisor_20260301",
  "name": "advisor",
  "model": "claude-opus-4-8"
}
```

This pairing is valid. `claude-opus-4-8` and `claude-opus-4-7` can advise exactly seven executors: `claude-haiku-4-5`, `claude-sonnet-4-6`, `claude-sonnet-5`, `claude-haiku-5-5`, `claude-opus-4-6`, `claude-opus-4-7` and `claude-opus-4-8`. If the service later moves its translator to a model outside that list, such as `claude-sonnet-5-5`, the definition above returns `400 invalid_request_error`. The display code should confirm that the `content` of the `advisor_tool_result` block is `advisor_result` before reading `text`.